Ben asks Claude Code to regenerate a config file from scratch. It overwrites the existing file straight away, without opening it first. He remembers Claude always reading a file before replacing it, and a teammate says that still happens for her.

Both observations can be right. Claude Code 2.1.228, released August 11, 2026, changed the Write tool so that newer models could overwrite an existing file they hadn't read in the current session. This brought Write in line with the Edit tool's rules. Older models were still required to read the file first.

The rule therefore depends on the Claude Code version and on which model the session uses. If Ben wants the old contents taken into account, he can ask Claude to read the file before it writes the new one.